**Q: New to html-plan here. What goes inside a claim, in what order, and what does the person reading it end up with?**

A `doc-claim` in the html-plan plugin follows a fixed order:

1. A `<p>` holding the claim, as the first child. `<code>` and `<b>` are fine inside it.
2. One exhibit, such as a mockup or a state machine.
3. A `doc-ask` or a `doc-note`, if needed.
4. Child claims.

On the finished page the reader gets numbered claims, and a tap on a claim opens it along with every claim under it. Every closed parent shows a count of decisions. Parents stay pinned while the reader scrolls, and every claim has a comment button.